A team building a building-inspection app tests a change that stops re-uploading long, payload-heavy conversations to the Claude API. On the office's fast network the improvement is invisible, and their timer starts only once the request has gone out. Inspectors, meanwhile, work on slow mobile connections.

The change is a message thread, under which each call after a conversation's first sends only new messages. Its gain is in time to first token as the client sees it, and the test setup hides it in two ways.

Starting the clock after the send excludes the upload, so the timer must start before the request is sent. A fast office link also makes large uploads cheap, so the measurement must run over production's uplink, here the inspectors' real connection. Without both corrections, the timing misses the very thing the thread removes.